Marisol runs a small consulting firm and pastes the same three pages of formatting rules into Claude every time she needs a client report: which fonts to use, how headings look, where the logo description goes. She wants Claude to learn the procedure once and follow it the same way each time.

Skills in Claude fit this need. A skill is a folder of instructions, scripts, and resources that Claude loads dynamically to perform better on a specialized task. Marisol can put her brand guidelines into a skill, which teaches Claude to produce her documents in a repeatable way.

Brand-consistent documents are one use among several. A skill can also teach Claude to analyze data by an organization's specific workflows or to automate personal tasks. In the Claude apps, the feature requires code execution to be enabled.